**Do I need a separate DNS proof for every subdomain that my Linked billing app uses, and does it need renewing?**

Neither, if you prove the right level. For a Linked billing app (Claude Platform OAuth, beta), a proven domain covers itself and its subdomains, and it stays proven.

Coverage runs downward only, so sibling subdomains don't cover each other. With the homepage on `app.example.com`, a redirect URI on `auth.example.com` is left uncovered, even though both share a parent. Move the homepage to `example.com` and both hostnames fall under the one domain. Organizations with invoiced billing prove no domain at all, and the rule for redirect URIs doesn't apply to them.